A second-year graduate student has been attached to one project idea for months. He is uneasy that examining it closely might show it doesn't hold up, and he half hopes a planning exercise will simply confirm it.

The meta-framework (Skill 9) of the scientific-problem-selection skill in Anthropic's Bio-Research plugin addresses this during its preparation phase, before any ideation begins. It warns that the process will challenge the user's assumptions and that the initial idea may turn out to need major revision. It treats that outcome as the purpose of the exercise: "That's the point—better to know now than after 2 years."

The framework also sets a condition. Intellectual honesty is required, and the process only works if the user is rigorous. The student should therefore go in prepared to revise his idea substantially.